**Letting Claude read your files in a Claude Desktop on 3P chat**

To have Claude look at a document during a Chat conversation in Claude Desktop on third-party (3P), a user can attach the file, which Claude may then read but not modify. When the material is a whole folder, the conversation has to be inside a project to which that folder was added in Claude Desktop. This second route is the project folders capability, and it allows listing and reading files with no write access.